Teams adding the Zoom Meeting SDK to a front end can pick an official Zoom sample that matches their framework. A React project is served by `meetingsdk-react-sample`, an Angular project by `meetingsdk-angular-sample`, and a Vue.js project by `meetingsdk-vuejs-sample`. For vanilla JavaScript, Zoom publishes `meetingsdk-javascript-sample`. These repositories sit under github.com/zoom and are catalogued in `community-repos.md`, a reference file of the Zoom plugin in Anthropic's knowledge-work-plugins repository.